**Cora: a customer-data plugin for Claude**

Cora is a plugin listed in the Claude Marketplace. Connecting it brings a company's entire customer operation into Claude, and its listing summarizes the purpose in three sentences: "Query all your customer data. Prep for every meeting. Run agents that do the work."

The component behind those queries is called the Account Brain. According to Cora's listing, the Account Brain holds persistent memory across five kinds of customer information: the company's CRM (its customer relationship management system), support tickets, product usage, calls and Slack. The listing states the consequence directly: every query is grounded in the whole customer relationship rather than in one system's view of it.

Two kinds of request draw on this data. One is a question, such as which accounts are at risk this quarter and what to do about them. The other is a generated output. From live data, users can produce QBR (quarterly business review) summaries, prep docs, account briefs and dashboards.

Six tools come with the Cora plugin:

- `activate_skill`
- `call_tool`
- `list_custom_skills`
- `load_custom_skill`
- `search_tools`
- `whoami`

Three of these names refer to skills (`activate_skill`, `list_custom_skills` and `load_custom_skill`), two refer to tools (`call_tool` and `search_tools`), and `whoami` completes the set.